Lucas, a front-end developer, is sketching the columns of an admin table that will show his organization's telemetry export targets. He needs to know what each record contains.

The example response of the Claude API's List Telemetry Destinations endpoint (`GET /v1/organizations/telemetry_destinations`) shows these fields on a destination in `data`:

- `id`, and `type` with the value `"telemetry_destination"`
- `display_name` and `endpoint_url`
- `header_names`, an array of strings
- `state`, for example `{"type": "enabled"}`
- `workspaces`, for example `{"type": "all"}`
- `traces` and `delivery_health`, both objects
- `created_at` and `updated_at`, with timestamps such as `"2019-12-27T18:11:19.117Z"`

Lucas can put `display_name` and `endpoint_url` in the leading columns. Because `state` and `workspaces` are objects, his code reads the `type` inside each one.